On the morning that a newspaper moved a Claude project from the "metro" desk to the "investigations" desk, an editor checked the usage report and still saw "metro". Other rows showed no desk at all. He asked a developer to rerun the labeling script.

The desk labels are project tags, a beta feature managed through the Admin API with the header `ce-project-tags-2026-10-09`. When a project tag was changed recently, a report can show the previous value or no value, so the first step is to check the report again later.

If the change isn't recent, three causes are worth checking:

- The usage came before the tag was set.
- The usage has no project.
- The project was upgraded.

For the "metro" rows, the developer can compare the usage dates with the time of the change. For the blank rows, he can check whether that usage belonged to a project.